Esther Koroma handles operations at a design studio and has several legal jobs going at once. One is only a question, two involve contracts, and she keeps losing track of which have been reviewed.

The General Legal connector for Claude, offered by the law firm General Legal, lists five capabilities that match her workload. A user can start a matter from a question or a document, so her question can become a matter without a file attached. The two contracts can be securely uploaded, as can other documents. Review status can be tracked across her matters, which addresses the problem of losing track. When she needs to reach her attorney, she sends a message in the matter thread. Finally, she can download the versions that have been reviewed and released.